**What updates automatically in a local Code session**

The Claude Code engine embedded in Claude Desktop on 3P (third-party) has no self-update behavior under any setting of the update key; its version comes from the desktop app's own updater. Plugins are a separate matter. To halt their automatic updates in local Code sessions, an administrator can use the configuration key `disableAutoUpdates`. That block does not hold when a user has set the Claude Code variable `FORCE_AUTOUPDATE_PLUGINS`.